**Is `safeguards-data/slab-manifest/` cleaned up, even though top-level `slab-manifest/` isn't?**

No, the two behave the same way. When a customer-owned Amazon S3 bucket for Enterprise Frontier Safeguards (EFS, in beta) uses `safeguards-data/`, the prefixes beneath it follow the deletion and version-protection rules of the matching top-level prefixes. Objects under `safeguards-data/slab-manifest/` accumulate because nothing deletes them. Versions under `safeguards-data/slab/` can be permanently deleted only by the lifecycle rules, provided versioning is on and the bucket policy keeps `NobodyHardDeletesSlabVersions`. Under `safeguards-data/media/`, the media-erasure role can permanently delete object versions, and untracked leftovers from interrupted or repeated writes can remain.